**Acting on the tab Claude asked for**

With several tabs open, a call from Claude may name a tab other than the active one. A custom driver for the beta browser toolset in Anthropic's Python or TypeScript SDK has to direct the action at the named tab instead of whichever page it last used. The input that carries the name is `tab_id`, and each driver member taking it is bound by this rule.